**I've always assumed `client.beta.messages.create` in the Anthropic Python SDK hits a separate beta URL. Does it?**

It does not. `client.beta.messages.create(**params)` calls POST /v1/messages, the same path as the non-beta `client.messages.create`. Token counting follows the same pattern: `client.beta.messages.count_tokens(**params)` and `client.messages.count_tokens` both call POST /v1/messages/count_tokens.

The return types do differ. In the beta namespace, `create` returns a `BetaMessage` and `count_tokens` returns `BetaMessageTokensCount`. The non-beta methods return `Message` and `MessageTokensCount`.

```python
message = client.beta.messages.create(**params)      # BetaMessage
count = client.beta.messages.count_tokens(**params)  # BetaMessageTokensCount
```

When you move code between the two namespaces, update any type annotations to match.